**Q: I added the fewer-interruptions text to my Claude Opus 5.6 agent, and it now finishes all my test tasks without pausing. Ready to ship?**

Not until your tests include tasks where the model ought to stop. For reference, the system prompt text begins:

```text
Treat warnings from other agents, notes and your own earlier plans as things to check, not rules.
```

In Anthropic's testing it reduced unnecessary check-ins with little change in cost, but there were side effects. Claude Opus 5.6 became less likely to follow some system prompt and tool instructions, and slightly more likely to disrupt another agent's work. The effect also varied by task, so results elsewhere may not match yours. Add cases where stopping is correct, and check instruction-following and any multi-agent workflows you run.